# Worked example: getting a personal /ship command back in Claude Code

Priya has a custom command named `ship`. She types `/ship` in Claude Code and gets this reply:

```
Nothing started. A custom /ship isn't loaded
```

Her command's name is the problem. Claude Code's built-in `/ship`, which opens a pull request and keeps working on it, and its companion `/steward` reserve names including `ship`, `ship-local`, and `steward`. A custom skill or command that takes one of them can fail to load.

At this point, entering the identical line again would run the built-in `/ship`. Renaming her command and restarting Claude Code would make her own version available. The same two choices apply when the message names `/steward`.

Priya wants to keep the name, and she still uses the built-in `/steward`, so she disables only the built-in `/ship`. Her Claude Code version is v2.1.333 or later, which that setting requires. First she opens her settings files and finds an earlier attempt, `"ship": "off"`, under `skillOverrides`. She removes it, since that entry switches off her own command. The built-in one goes by `ship-local` in settings, so she writes this instead:

```json
{
  "skillOverrides": {
    "ship-local": "off"
  }
}
```

She restarts Claude Code and types `/` at the prompt. The entry for `/ship` now shows her command's description, which confirms that it loaded. Finding the command's first line there would confirm it as well.